**Allow workspace folders and the Claude Enterprise migration**

**Allow workspace folders** is a setting in **Organization settings > Capabilities**. A folder list set there can limit Claude Desktop's migration from a cloud provider to Claude Enterprise in the same way as the `allowedWorkspaceFolders` configuration key, which limits the folders that the migration brings. An administrator who is keeping that key out of the policy or profile shouldn't choose **Allow only the folders on the list**, and shouldn't turn the setting off, until all users have finished migrating.